A sustainable editorial calendar can record content roles, what the audience needs, dependencies, who owns review and checkpoints for measurement. Building a calendar with those five components is the task of an Agent Skill in the Claude marketplace plugin Content Writer Skills - Automations.app, and the skill's name is content-editorial-calendar.